**Question:** I'm new to how the Model Context Protocol evolves, and a colleague pointed me to a proposal marked "Draft". I assumed that just means somebody's rough idea that nobody has backed yet. Am I reading it right?

**Answer:** That reading undersells it. In the Model Context Protocol (MCP), major changes are proposed as Specification Enhancement Proposals (SEPs), and the Draft status has a specific definition: the SEP has a sponsor and is undergoing informal review. So a Draft SEP is already sponsored. The review it is getting is the informal kind. A different status, In-Review, is used for a proposal that is ready for formal review by the Core Maintainers.